Five commercial values can be supplied to the Claude for Manufacturing plugin through the environment, and each has its own variable name. A plant's labor rate goes in `MFG_LABOR_RATE`, and its burden or overhead rate goes in `MFG_BURDEN_RATE`. Margin rules are held by `MFG_MARGIN_RULES`. For downtime cost per hour the variable is `MFG_DOWNTIME_COST_PER_HOUR`, and the scrap costing basis is read from `MFG_SCRAP_COSTING_BASIS`.